Twenty-one tools, all but one of them prefixed with `pi_`, make up the toolset that Claude gains from the Pi Security plugin in the Claude marketplace. The count breaks down as four design review tools, four gatekeeper tools for issues and pull requests, three for remediation plans, three for threat models, two for findings, two for playbooks, one knowledge base tool, one report upload tool, and the unprefixed `whoami`.